Omar, a Slack workspace administrator, maintains a pinned message listing which Claude Code agent serves as each channel's own agent. He updates it from memory, and he keeps confusing those agents with ones that were merely let into a second channel.

The Claude Compliance API separates the two. A `ccr_agent_slack_binding_created` activity records that a Claude Code agent was assigned to a Slack channel or workspace as its dedicated agent.

```
GET /v1/compliance/activities?activity_types[]=ccr_agent_slack_binding_created
```

It carries `agent_id`, `slack_channel_id` (like "C01ABC...", empty for a whole-workspace assignment) and `slack_team_id` (like "T01ABC..."). An access scope is different: recorded as `ccr_agent_slack_access_scope_created`, it grants access to an additional channel beyond the assigned one. Omar's list of dedicated agents should come from binding activities, including `ccr_agent_slack_binding_deleted` for assignments that were removed.